RAG, short for Retrieval Augmented Generation, addresses a basic challenge of asking Claude about a massive document: how to get the right information to the model without hitting limits or degrading performance. An 800-page financial report illustrates the problem. The answer to a user's question sits somewhere in those pages, and Claude needs access to that content in order to help. RAG extracts just the sections that matter for the query and passes those to Claude.